**`git worktree list` and `git worktree remove` for leftover session worktrees**

`git worktree list`, run in the project directory, shows the leftover worktrees that Claude Code background sessions can leave in `.claude/worktrees/`. Remove each leftover entry by its path:

```bash
git worktree list
git worktree remove <path>
```

The list can be incomplete. Directories that git no longer recognizes don't appear in it, so you have to remove those yourself. Leftovers exist because some worktree directories stay on disk after you delete a session in agent view, a research preview feature.